A developer building a Zoom Video SDK application on Linux may need a simple way to send commands to a bot, report status, or steer a media pipeline. For these three purposes the partner-built Zoom plugin for Claude, published in the anthropics/knowledge-work-plugins repository, points to chat. Its guidance applies specifically when the messages serve as a light control or status layer surrounding the media work, and it appears in the plugin's Linux chat example at skills/video-sdk/linux/examples/chat.md.